"⚠️ Code review skipped" is how a pull request comment from Claude begins when Claude Code's Code Review feature skipped a review because the organization's budget can't cover it. The rest of the comment's wording tells you the specific reason. In some of these cases, though not all, a check run titled **Code review declined** shows up on the pull request as well.